Table 1 in Task 5 (Report Assembly) of the initiating-coverage skill, part of the equity-research plugin in Anthropic's anthropics/financial-services repository, is the Page 1 Summary Financials. Claude is told to build it from the `Income Statement` tab of the company's financial model workbook. The key rows are Revenue, Gross Profit, EBITDA, Net Income, EPS (earnings per share) and FCF (free cash flow). The years are 2022A, 2023A, 2024A, 2025E, 2026E and 2027E, and the finished summary table shows growth rates and margins.